Aisha, a backend developer, asks Claude Code to file a Jira issue through her company's connector. The tool shows as disabled and the call is rejected, although a teammate in another group can use it.

Her organization is on a Claude Enterprise plan and her role is set to "Custom." Connector permissions on custom roles are enforced in Claude Code as well as in the Claude apps, and in Claude Code a blocked connector tool is rejected and appears as disabled. The block comes from the organization-wide tool policy or from the highest grant across her roles, whichever is stricter.

Claude Code adds one more layer: Managed Settings policies and connector permissions combine by the most restrictive, so a tool runs without a prompt only when both allow it. Aisha should ask her administrator to review her role grants on the Connectors tab of the role editor.